**Holding a `wait` call and the prompt cache**

Holding a `wait` call, part of async tools on the Claude Messages API, means leaving Claude's call to the wait tool unanswered until a result arrives, the user writes, or a time limit passes. No request is open during that time. If the hold lasts longer than the prompt cache's lifetime, the cache is lost. The length of one wait is bounded by the smaller of `timeout_seconds` and `max_wait_seconds`, when either is set.